**Turning off OpenTelemetry tracing in the Anthropic Go SDK**

*How do I stop anthropic-sdk-go from emitting OpenTelemetry spans?*

You have two switches, and either one works. In code, hand the client this option:

```go
option.WithoutOpenTelemetry()
```

Or set this in the environment:

```
ANTHROPIC_OPEN_TELEMETRY=false
```

Both disable the native OpenTelemetry tracing that the Anthropic Go SDK gained in version 1.81.0 (2026-10-14). With that feature left on, an app that registers a global tracer provider gets SDK spans exported alongside its own traces, and requests pick up trace context headers from the global propagator.